**Scope of a preserved-thinking migration**

The scope of a preserved-thinking migration covers all code that builds or touches `system`, `tools` or `messages` between two Claude API requests of one conversation, since those three parts are what a replayed `thinking` block is checked against on models such as Claude Fable 5.2. The request builder is only the start. Also included are compaction or truncation, reminder or context injection, media handling, plugin or MCP connection, sub-agent transcripts and model switching.